**`compact_20260112` in the Claude TypeScript SDK tool runner**

`compact_20260112` is the `context_management` edit type that turns on server-side compaction, in which the Claude API summarizes the conversation. In the TypeScript SDK for API version `2026-10-21`, pass it to `client.beta.messages.toolRunner` together with the `compact-2026-01-12` beta, next to the runner's usual parameters. A `trigger` of type `input_tokens` sets the token count at which compaction happens automatically.

```typescript
const runner = client.beta.messages.toolRunner({
  // ...
  betas: ["compact-2026-01-12"],
  context_management: {
    edits: [{ type: "compact_20260112", trigger: { type: "input_tokens", value: 100_000 } }]
  }
});
```